`/workspace` serves as the working directory in the Python call below, which starts `EnvironmentWorker`, the SDK worker for self-hosted sandboxes in Claude Managed Agents (beta). The directory must already be present when the worker starts, so set it up ahead of this call. Here `get_order_status` is a custom tool, meaning one implemented in your code.

```python
await EnvironmentWorker(
    client,
    environment_id=environment_id,
    environment_key=environment_key,
    workdir="/workspace",
    tools=lambda env: [*beta_agent_toolset_20260401(env), get_order_status],
).run()
```